A subtitle-checking agent for a film distributor works through a two-hour script on Claude Opus 5.5. Counting characters per line is dull work, so the developer routes those turns of the same conversation to Claude Haiku 5.5, then routes back. The cheap turns arrive with no cache reads, and the whole script gets processed again.

Prompt caching on the Claude API reuses an already-processed prefix made of tools, system prompt and messages, and each cache is scoped to one model. Haiku 5.5 cannot read what Opus 5.5 wrote. Tool changes, system prompt changes and effort changes have cache-preserving forms on supported models, but a model switch has none.

The design that fits leaves the main loop on Claude Opus 5.5 from start to finish. When the character counts are needed, the loop spawns a subagent on the cheaper model for that sub-task, and the main conversation's cache stays usable.